**Q: Hi! We want Claude Code sessions to reach an internal app behind Google's Identity-Aware Proxy with a service account key held on our self-hosted Agent Proxy. How do we store it, and which hosts do we allow?**

Store the Google Cloud service account key file itself as the secret value, as JSON or base64 on one line. In the proxy's secrets file, the entry's `allowed_hosts` must list `oauth2.googleapis.com` and the hosts that the tokens go to. For hosts behind Identity-Aware Proxy (IAP), the proxy creates ID tokens from the key.

```yaml
example-sa-key:
  material: file:/etc/agent-proxy/secrets/example-sa-key
  allowed_hosts: [oauth2.googleapis.com, app.example.com]
```

In this entry, `app.example.com` stands for your IAP-protected host. Keep Anthropic's hosts out of the list.